The summary attached to a pull request in a loyalty-points service lists one lost-update bug three times and includes a finding that the code disproves. The team's lead agent had pasted its reviewers' reports together.

In the Claude Managed Agents specialist pattern for code changes (multiagent sessions, beta), the lead is more than a relay. It makes the change itself, sends the same brief to several read-only reviewer threads, and hands the test writer a self-contained brief. Each thread has its own conversation history, so that brief should carry the module path, the behavior to pin down and the test command. When reports return, the lead de-duplicates the findings, checks each one against the code, and keeps the fix and the summary for itself.

Put these duties in the `system` argument of the lead's `client.beta.agents.create` call in the Python SDK:

```python
system="Make the change yourself. Brief the reviewers and the test writer. De-duplicate their findings, check each against the code, and write the fix and summary yourself."
```